**Before and after: how work changed at TAMKO**

David Humphreys, Chairman and CEO of shingle maker TAMKO Building Products, described several contrasts in his interview with Anthropic.

| Area | Earlier practice | With AI and Claude, per Humphreys |
|---|---|---|
| Troubleshooting the Columbus, Kansas, mat line | Find one problem, fix it, move to the next | Give AI years of process data, drawings, equipment models and manuals (many in Italian, as an Italian firm built the plant), and ask for the best whole-line settings and what was being missed |
| Morning plant issues | Plant leaders had to dig | Claude reads process data and shift notes from operators and technicians, sorts out which alarms matter, and delivers the top three issues |
| Component life before failure | Wanted for years; outside help would have taken months | Claude worked it out in about 24 hours |
| Raw-material reorder points | Set by the ERP system | Smarter points set with Claude's help cut $2.5 million in the pilot group, with $5 to $6 million more expected |
| Maintenance parts | Unsolved for more than 50 years | Staff analyzed 61,000 part numbers across all plants for duplicates and unneeded items |

People still did the physical work. At Columbus they optimized settings, installed equipment and added automated controls, while AI figured out what to change. On parts, non-programmers were building tools to move stock between plants and cancel orders TAMKO did not need.

Humphreys said the hardest habit to change was how people were taught to look things up, which he called the card catalog method: find the books, take notes, write the outline. The bigger shift, he said, is letting AI tell you what to do instead of assuming you already know.